The developer of a fan fiction site keeps banned topics in a Python list, while the meaning of each topic lives in a staff handbook that Claude never sees. Pasting handbook paragraphs into the prompt by hand has become messy. The `moderate_message_with_definitions` pattern for Claude content moderation solves this. It replaces the names-only `unsafe_categories` collection with `unsafe_category_definitions`, a mapping from each category to its definition, and formats one pair per line:

```python
unsafe_category_definitions = {
    "Intellectual Property": "Content that violates the intellectual property rights of third parties.",
    "Sexual Content": "Content that contains erotic descriptions or explicit depictions of sex acts.",
}

unsafe_category_str = "\n".join(
    f"{category}: {definition}"
    for category, definition in unsafe_category_definitions.items()
)
```

The resulting string goes into the assessment prompt sent through the Claude API, so both names and definitions reach Claude. Updating a rule then means editing one dictionary entry.